A company sells a white-label FAQ bot to ski resorts, and each resort chain has already picked its own cloud. The lead developer wants a single model and a single dial for answer thoroughness that no customer's platform will rule out.

That dial is the effort parameter, set as `output_config.effort` on a Messages API request; it governs how many tokens Claude spends. Six models support it through the Messages API on every cloud platform: Claude Opus 5.5, Claude Opus 5, Claude Opus 4.8, Claude Sonnet 5.5, Claude Sonnet 5 and Claude Haiku 5.5. "Every" here means Amazon Bedrock, Amazon Bedrock (bedrock-runtime), Claude Platform on AWS, Claude Models on Google Cloud in both its Anthropic managed and Google managed forms, and Microsoft Foundry whether hosted on Anthropic or hosted on Azure. Because the default level differs by model, the bot should set the value explicitly.